Before her team connects a new add-on to Claude, an IT administrator writes up an inventory of everything it exposes. For the DevRev plugin in the Claude marketplace, she has noted the tools for issues, tickets and enhancements and wants to know whether anything is missing from her list.

The DevRev plugin lists 14 tools in total. Ten of them belong to the groups she has already covered: four for issues, three for tickets and three for enhancements. The remaining four stand outside those groups:

- `get_part`
- `hybrid_search`
- `get_org_user`
- `fetch_object_context`

Her inventory is complete once these four are added to the ten. All 14 tools belong to a plugin that lets Claude interact with a DevRev workspace, search the company's enterprise knowledge graph and manage customer-product relationships.